Listing the remote sessions of specific projects from the new projects experience takes two steps in the Compliance API. First, find the projects through the project endpoints, where they show `is_coordinated` as `true` and an ID with the `chan_` prefix. Second, pass those IDs to the remote session list, which takes no other projects' IDs in its `project_ids[]` filter. This coverage began on November 30, 2026, in beta for Claude Enterprise organizations.

```text
project_ids[]=chan_...
```